Each time he starts a conversation with Claude, a biostatistician pastes the same three lines from a text file on his desktop: who he is, that he wants assumptions listed, and that he prefers short answers. On days when he forgets, he has to ask for a rewrite.

Global instructions replace that habit. They are standing instructions that the user writes for Claude, and Claude has them in its context in every chat. He writes the three lines once as global instructions and stops pasting them. They differ from the system prompt, which is also in every chat but is written by Anthropic.

Since global instructions are always included, they take up room in the context window of every chat. Background that matters to only some of his conversations fits better in a folder of files that Claude can reference.